**Q: Any hard numbers on Claude helping Thomson Reuters fix production problems?**

There is one concrete example, from CTO Joel Hron in Anthropic's July 8, 2026 article. He pointed to an error-remediation tool that Thomson Reuters built on Claude for internal use. With it, a production issue went from three hours of root cause analysis to a four-minute fix. The figures are Hron's and concern that one issue. He summed up why it matters: "The ability to get back to health within minutes versus hours is a material difference."